Product safety leaflets at a toy importer go through a clumsy cycle: an agent writes a draft, a script sends it to a second prompt for scoring, and the score is pasted back with "try again". The developer is tired of maintaining that loop.

Outcomes in Claude Managed Agents (beta) provide a rubric-graded iterate loop. A rubric is the list of criteria that the work must meet, such as naming the age range and listing small parts. The client defines the outcome by sending a `user.define_outcome` event to the session. A grader then evaluates the agent's work, and the agent iterates against the rubric.

The evaluation is visible in the `span.outcome_evaluation_*` events, so the importer's app can watch those to follow grading in place of its own scoring script.